A freelance translator wants Claude to keep track of her clients and their preferred terms over time, and she wants to choose where on her disk that record is stored.

The Memory server, an official Model Context Protocol (MCP) reference server, is a persistent memory system based on a knowledge graph. She adds it to Claude's configuration under `mcpServers`:

```json
{
  "mcpServers": {
    "memory": {
      "command": "npx",
      "args": ["-y", "@modelcontextprotocol/server-memory@2.2.2"],
      "env": {
        "MEMORY_FILE_PATH": "/path/to/memory.jsonl"
      }
    }
  }
}
```

The `MEMORY_FILE_PATH` environment variable gives the path of the memory `.jsonl` file, so she replaces `/path/to/memory.jsonl` with her own location. The package stays pinned to an exact version. She checks npm for the current one and updates it after security fixes, knowing that dependencies are not covered by the pin.